Three scopes grant read access to a plugin marketplace by its ID. On an Admin API key, either `read:plugins` or `read:org_audit` is enough. On a Compliance Access Key, the scope is `read:compliance_org_data`, which works for this call only as long as the Compliance API is enabled. These are the accepted credentials for Get Plugin Marketplace, the `GET /v1/organizations/plugin_marketplaces/{marketplace_id}` call of the beta Plugins API in the Claude API, which is limited to Claude Enterprise organizations without HIPAA readiness enabled.